**Reference: The Eight Tools of Instant Website by WeInc**

Instant Website by WeInc, a plugin in the Claude marketplace, turns a sentence about a business into a working website with a live link that anyone can visit. What it delivers is neither a mock-up nor a file of code. It gives Claude eight tools.

| Tool | Purpose |
|---|---|
| `instant_website` | Make the site |
| `publish_website` | Put the site live |
| `read_website` | Change the words, paired with `edit_website` |
| `edit_website` | Change the words, paired with `read_website` |
| `check_domain` | Check whether a name is free |
| `connect_domain` | Use a domain the user owns |
| `my_websites` | Named in WeInc's listing without a description |
| `website_details` | Named in WeInc's listing without a description |

**Editing.** The pair `read_website` and `edit_website` covers changes to wording. A site owner asks Claude for the change, such as updated opening hours, an added service or another headline. The wording is edited by Claude in the chat, and the change is published when the owner says so.

**Domains.** Two tools serve users who want their own web address. With `check_domain`, Claude finds out whether a name is free. With `connect_domain`, Claude connects a domain that the user already owns. Having one's own domain is part of a paid WeInc plan.